**Reaching an MCP server's tools from your application**

Suppose your application's server needs functionality that lives outside it, offered as tools by a Model Context Protocol (MCP) server. Something has to carry messages between the two and deal with the details of the protocol. That job belongs to the MCP client. Your server tells it what is needed, for example a list of tools or the execution of one tool, and it passes the messages on your behalf. Every tool the MCP server provides is reached through this bridge.